**Do automated changes to Claude in Slack leave a record?**

When an organization's own systems reconfigure Claude's Slack channels and workspaces, nobody is making the edits by hand, so an admin may wonder where those changes show up afterward. They are recorded as events. For Claude Enterprise organizations using the beta Claude Tag API, the place where a Claude Tag change records its events is the Activity Feed.